A prompt that asks Claude to moderate many user messages at once can state its expectations on coverage, count and format. Coverage means that every message gets analyzed for a violation. On count, Claude is told to select any number of violations that reasonably apply. For format, the response should contain neither markdown formatting nor code fences, and the example Python code passes the reply text straight to `json.loads`. Anthropic's batch content moderation example for the Claude API puts these three reminders at the end of the prompt under the heading "Important Notes".